Does a JSON schema force Claude Fable 5.2 to reason in JSON? It does not. When a Claude API request combines thinking with structured outputs, the thinking remains free of the schema. The reason lies in how the compiled grammar, the form into which the API turns the schema, is handled: its state starts over from one section of the response to the next. This resetting of grammar state holds on all Claude 5.5 and earlier models and on Claude Mythos Preview.